**I'm new and working through the Claude Academy course on Claude with Amazon Bedrock. What does a whole Python request look like when I send a PDF, ask about it and want citations back?**

Read the file in binary mode (`"rb"`), then put a document part and a text question in the same user message. The course's example uses `earth.pdf`, saved in the same folder as the code:

```python
with open("./earth.pdf", "rb") as f:
    file_bytes = f.read()

messages = []

add_user_message(
    messages,
    [
        {
            "document": {
                "format": "pdf",
                "name": "earth",
                "source": {"bytes": file_bytes},
                "citations": {"enabled": True}
            }
        },
        {"text": "How were Earth's atmosphere and oceans formed?"},
    ]
)

response = chat(messages)
```

Here `add_user_message` and `chat` are functions that the lesson's code calls: the first receives the `messages` list and the two parts, and the second receives `messages` and returns the response. The `"citations": {"enabled": True}` entry makes Claude track where it finds information and return citation data.